Working with a cart or reaching checkout needs no extra flow in a shopping agent built on anthropics/commerce-agents. Four cart tools (`get_cart`, `add_to_cart`, `update_cart_item`, `remove_from_cart`) and `checkout` come with every such agent, as do `load_skill`, `get_preferences`, `get_fulfillment_options` and `present_suggestions`. If `enable_disclosures` is set, the agent has `present_disclosure` as well. These nine tools, with the conditional tenth, are the shopping agent's base tools.